**Environment variables and the `sec-default` mod**

Plugins in Claude Code read and change the environment through two engine events, `env.get` and `env.set`. The built-in `sec-default` mod, which protects an organization's settings from the plugins a person installs, hooks both. The environment matters to it in three ways.

The first is overhead. A hooked event runs a chain, the ordered series of plugin hooks on it, and with `sec-default` seated this applies to any plugin's `env.get` and `env.set`, just as it does to `ui.log`, `session.identity`, `session.info`, `session.redact` and `wasm.compile` (whose bytes are carried as base64). A write is slower when it comes from outside the organization's tiers, because that `env.set` waits until the policy has been read. Each `tool.offer` that runs a chain waits on the same read.

The second is an exemption for reads. If the copy built into Claude Code is the sole plugin hooking `env.get`, a `$.env.get` call runs no chain. The mod would have done nothing except pass the event on, so the engine answers directly.

The third is a known limit involving `HOME`. `sec-default` locates the user settings file in the config folder as first read. A `HOME` value set before that read moves the folder, and it can come from an `env` entry in settings or from a mod that acts ahead of a reload of `sec-default`. The hold on settings writes is best effort in other respects too: it covers no direct write of a managed file, and a user file that links to a project, local or managed file opens the linked file.